Everything worked on Kwame's laptop. He added his inventory server to Claude Code from the terminal, every packaged instruction set loaded, and he was ready to call it finished and submit the server to the connector directory.

That test leaves gaps for skills served through the MCP Skills extension. For a server added directly, such as with `claude mcp add`, Claude Code skips two sets of limits, so Kwame must check both himself.

The first is the 32 KiB limit on `SKILL.md` frontmatter as JSON. The second is the set for skills that Anthropic scans, which includes skills from directory connectors. All listed files must return in less than 55 seconds in total. Archives, compiled or minified code, and system files such as `.DS_Store` stay out. Paths stay within 400 bytes and 10 segments, including the skill's folder, using letters, digits, `.`, `-`, and `_`.